A model that is visible in Claude.ai may be missing from the Excel add-in for two reasons. First, only the Claude models that work best for Office tasks are offered there. Second, the organization's model access settings may not permit that model for the user's role. Both filters shape the model list in Claude for Excel and the rest of Claude for M365 (Microsoft 365). The Claude.ai access settings are not what decides the list for users connected through Amazon Bedrock, Google Cloud Vertex AI, Microsoft Foundry, or an LLM gateway.